**Four Ways to Grade an Eval of a Claude Application**

An eval measures whether an application built on Claude works. It has input examples, a runner that sends each input through the app, and a grader that turns each output into a score or a pass/fail. Graders come in four kinds, listed here roughly from cheapest to most expensive.

A *programmatic check* is code that inspects the output: exact match, contains-substring, JSON validation against a schema, a classification label from a fixed set, code that compiles, or a test that passes. It is deterministic and free. It suits constrained outputs such as numbers, closed-set labels, structured data and pass/fail results. On free-form prose with many valid phrasings it becomes brittle, and a judge model does better.

A *pairwise blind comparison* shows a judge the input and two candidate outputs, usually the current system's and a baseline's, and asks for the better one. A short rubric is optional. Judges compare two outputs more reliably than they place one on an absolute scale, so with fuzzy criteria this tends to be more accurate than scoring each side and subtracting. Comparative questions, such as a migration or v1 against v2, fit it naturally.

A *model-graded pointwise rubric* is a second Claude call that reads the input, one output and a rubric, then returns a score with a short explanation. It serves open-ended outputs with clear quality criteria, evals with no baseline, and teams that want an absolute per-case number instead of a win rate.

A *human spot-check* covers outputs for which even a rubric is hard to write, such as whether a legal brief shows sound reasoning. A handful of hand-graded examples may be worth more than a hundred model-graded ones, though hand grading limits how often the eval can run.